When an app needs the control bar, chat and user list placed in its own layout, the developer joins the session and then shows each piece in a separate container. That approach is Component Mode of the Zoom Video SDK UI Toolkit:

```javascript
uitoolkit.joinSession(container, config);
uitoolkit.showControlsComponent(controlsContainer);
uitoolkit.showChatComponent(chatContainer);
uitoolkit.showUsersComponent(usersContainer);
```

If the full interface is wanted as is, the first line alone, `uitoolkit.joinSession(container, config)`, delivers it. This is Composite Mode, which the Zoom plugin in Anthropic's knowledge-work-plugins repository labels the easiest option in its pre-built video UI guide.